# Questions and Answers on Zoom REST API Responses

These answers reflect `common-errors.md`, the troubleshooting reference in the partner-built Zoom plugin in Anthropic's knowledge-work-plugins repository.

**A DELETE call came back with no body. Did it fail?**
If the status was `204 No Content`, it succeeded. That status is common for UPDATE and DELETE operations. By contrast, `200 OK` comes with a response body to parse.

**Where is the URL of a newly created resource?**
After a `201 Created`, the `Location` header holds it.

**What separates a 400 from a 409?**
A `400 Bad Request` is an invalid request, typically from invalid JSON, validation errors or missing required fields. A `409 Conflict` is a resource conflict, such as a duplicate operation or an email that already exists, and unique identifiers solve it.

**Are 401 and 403 fixed the same way?**
They are not. `401 Unauthorized` means authentication failed, through an invalid or expired token or an absent `Authorization` header, so the token should be refreshed and its format checked. `403 Forbidden` means permission was denied, through missing scopes, a user without permission or ungranted shared access, so required scopes should be added and the user role checked.

**Does Zoom error code `3001` have one remedy?**
It has two, both under HTTP 403, and the message decides between them. For "This user is not allowed to access this resource.", confirm that the user is an Admin or Owner, see whether the endpoint needs admin-level scopes, and use an account-level scope such as `meeting:write:admin` instead of `meeting:write`. For "Authenticated user has not permitted access to the targeted resource.", the user has not authorized shared access permissions for the app and should be sent to Zoom's support article "Allowing Apps Access to Shared Access Permissions".